An organization on the first-party Claude API is the place to create an app when the organization behind Claude Models on Google Cloud (Anthropic managed) can't support the sign-in feature you want. That workaround applies to signing in with Claude (beta), which the Google Cloud offering doesn't support. Three other features are also absent from the offering: MCP tunnels, workload authorization grants (beta), and linked billing (beta).